**Is there a settings-level cap on which env vars Claude Code's HTTP hooks may put in headers, beyond each hook's own list?**

That's `httpHookAllowedEnvVars`, an array of environment variable names:

```json
{
  "httpHookAllowedEnvVars": ["MY_TOKEN", "HOOK_SECRET"]
}
```

A hook covered by this key can interpolate a variable into a request header only when two lists both name it: the hook's `allowedEnvVars`, and this setting's list after arrays from all settings files merge. The example limits interpolation to `MY_TOKEN` and `HOOK_SECRET`. Managed settings cover organization-deployed hooks, and any settings file covers other hooks.

By default the key is unset, leaving each hook's `allowedEnvVars` in charge. The Agent SDK's `managedSettings` option ignores a non-empty list; use its `settings` option.